Timing figures for a Managed Agents thread on Amazon Bedrock arrive with the session's thread list. Active time, duration and startup time are given in seconds as `active_seconds`, `duration_seconds` and `startup_seconds`. In the sample response of List Session Threads, part of the beta Managed Agents API of the Claude API, these three numbers are grouped in the thread's `stats` object. Token counts and cost are kept elsewhere, in the thread's separate `usage` object.